`async_tools_unsupported` is an error code that Claude Managed Agents returns in `error.details.error_code` on a 400 response when session creation fails. It concerns async tools, the feature that lets an agent keep working while tool calls run. The code means that a model doesn't support them, or that they aren't offered to the caller or for the session's configuration. Create the session again without the `async_tools` field.